Where does each model ID go when one Claude model writes and another advises? The writer's ID belongs at the top level of the Claude API request, in `model`; that model is the executor. The ID of the model giving strategic guidance belongs in the `model` field nested in the beta advisor tool's definition; that model is the advisor.

```json
{
  "model": "claude-sonnet-4-6",
  "tools": [
    {
      "type": "advisor_20260301",
      "name": "advisor",
      "model": "claude-opus-4-8"
    }
  ]
}
```

Swapping the two IDs in this excerpt would make `claude-sonnet-4-6` the advisor to `claude-opus-4-8`, an invalid pair that returns `400 invalid_request_error`.